Speed, privacy and offline availability favor Apple's on-device model in the Foundation Models framework, but that model is built for lightweight work. A feature that must search the web, execute code on the server, handle a larger context or apply frontier reasoning is a reason to move up to Claude. The beta Swift package Claude for Foundation Models makes the move small, because Claude is driven by the same `LanguageModelSession` API. Your app picks per session by passing a `ClaudeLanguageModel` as the `model:` argument:

```swift
let session = LanguageModelSession(
  model: ClaudeLanguageModel(name: .opus5_5, auth: auth)
)
```